"Always Save New Refresh Token" is the third best practice in the Zoom plugin's OAuth token lifecycle guide. After a Zoom token refresh, the app must store both values that come back, the new `access_token` and the new `refresh_token`:

```javascript
const { access_token, refresh_token } = await refresh();
await saveTokens({ access_token, refresh_token });
```

The guide marks saving the access token alone as wrong. Zoom rotates refresh tokens on every refresh, so the previously stored one is no longer valid.